Python's `re` module can split Claude's ticket classification response into its parts, because the summary and the intent each sit in their own XML tags. Given the response text in `summary_and_intent`, this code extracts the summary:

```python
import re

summary_match = re.search(
    r"<summary>(.*?)</summary>", summary_and_intent, re.DOTALL
)
summary = summary_match.group(1).strip() if summary_match else ""
```

A second regular expression does the same for the `<intent>` tags. With the parts separated, the application can act on either alone, such as assigning the ticket from the intent only.